A Claude Managed Agents session points at its input data by file ID, so the ID has to exist before the session is created. Getting one in TypeScript means opening the local file with `fs.createReadStream` and handing that stream to the beta method `client.beta.files.upload`. Keep the returned `id` for the session's file reference.

```typescript
import fs from "fs";

// client is an Anthropic instance from @anthropic-ai/sdk
const uploaded = await client.beta.files.upload({
  file: fs.createReadStream("inventory.csv"),
});
const fileId = uploaded.id; // the value the session will reference
```